**Q: Non-streamed replies on self-hosted Claude Managed Agents: what number should I put in for the read timeout on our model gateway and the proxies around it?**

Use the value of `limits.model_call_timeout` on your server. It is 20 minutes by default, so on an unchanged configuration the read timeouts should be 20 minutes. If you've set that limit to something else, match your value.

Apply it to the model gateway, which carries the server's model calls, and to its proxies as well. This matching comes up in two situations in self-hosted Claude Managed Agents: as the first step of turning streaming off, and as the fix when replies don't stream and only the long ones fail.